A tripped circuit breaker in Inference hooks means that enforcement has stopped. Inference hooks, available only to Claude Enterprise organizations, hold prompts and tool calls until your AI security server returns an allow or deny verdict. The breaker trips after sustained webhook failures that are attributable to that server. From then on the server is not contacted, and every inspected request is treated according to your **Failure handling** choice. If that choice is **Block the request**, users in your organization are blocked for as long as the breaker stays tripped.